Before linking her savings and credit card to an AI assistant, Amara, a night-shift nurse, has one question: could it transfer her money, pay something on its own, or put her savings into stocks?

With Personal Finance in Claude, the answer is no. Anthropic's November 5, 2026 announcement of the beta states: "Access is read-only, so Personal Finance can't move, manage, or invest your money." Read-only means that Claude can answer questions from the balances and transactions in the accounts Amara connects but cannot act on the funds in them. She can ask it to add up her spending across accounts or build a calendar of what's due. Paying those bills, shifting money between accounts and making investments are things Personal Finance cannot do, so she handles them outside it.